**Keeping state across MCP tool calls**

Suppose Ana asks Claude to start planning a team offsite through her company's room booking MCP (Model Context Protocol) server. Claude calls `create_event`, and the server saves the event and returns an ID for it. When Ana then asks for room 3 on Monday at 10 a.m., Claude calls `add_room` with that ID, and the server locates the offsite and books the room. The ID acts like a coat check ticket, tying later calls to the saved record without any session. The MCP specification's name for this kind of ID is a handle.